Someone looking for lessons on generating test datasets, running an evaluation (an "eval") and grading the results will find them in Claude Academy's course "Claude with Google Cloud's Vertex AI". Grading gets two separate lessons there, one model-based and one code-based, and another lesson lays out a typical eval workflow. All of this belongs to the Prompt evaluation module, which comes before the module on prompt engineering techniques.